`aws-external-anthropic.{region}.api.aws` plays two roles for Claude Platform on AWS. It is the hostname in the base URL, and it is the service's private DNS name under AWS PrivateLink. Once private DNS is enabled on the interface VPC endpoint, the name resolves to that endpoint inside the VPC. The SDK client and cURL requests therefore keep the base URL that they already use.